Caylent Accelerate is Caylent's agentic delivery system, built on the Claude Agent SDK, and one of its engagements was a database migration for a global enterprise SaaS company. Anthropic's case study of Caylent states that this migration was completed 58% faster. The same customer also eliminated $600,000 in annual licensing.